**Three situations behind one ambiguous MCP status (Claude Agent SDK)**

An MCP server that is still connecting, one whose tool list came from the cache, and one that ran past its connection deadline can look identical when a Claude Agent SDK query begins. The init message, a `system` message with subtype `init`, may label all three `"pending"`, although timing can make the server with the expired deadline show `"failed"` instead. Since the label can't separate a healthy server from a troubled one, don't treat it as an error at init. A later status check is needed to learn the outcome.